After wiring up the first of several factories to an AI model, a systems architect estimates the remaining sites and sees a schedule that stretches too far. Should each site get its own build?

TAMKO Building Products met the same choice while linking Claude to its data. The shingle maker first built its connections one plant at a time. CEO David Humphreys said it became clear that this would take too long, because TAMKO's plants have so much in common. The company changed course and built six shared connections for the whole company instead, as enterprise integrations using the Model Context Protocol (MCP). Humphreys described the effect of that data work in these words: "When AI knows your plants, you stop telling it what to do. It starts telling you."